A product manager at a project-tracking vendor has three large companies about to use the vendor's Claude connector. She drafted a ticket asking engineering to set up a separate sign-in app for each company, so that one customer's staff can't see another's projects.

The ticket isn't needed. A connector built on a remote MCP server doesn't require a separate OAuth application for each enterprise customer. Unless the connector's listing asks for credentials at connection time, enterprise customers connect through the same OAuth application as everyone else. What each user can reach should be scoped with the service's own per-user permissions rather than with a per-tenant OAuth app.

Two cases work differently. An organization can use auto-connect to connect users without an interactive consent step, and a customer can supply its own OAuth client through such a listing or a custom connector.